**Q: I put together a plugin in Claude and two people on my team keep asking for it. Can I just send it to them?**

Yes, if your organization is on a Claude Team or Enterprise plan. Anthropic announced this in the Claude changelog entry "You can now share plugins": you can share a plugin with specific people in your organization, the same way you share skills. One condition applies to the plugin itself, which is that it has to be one you uploaded or created. Since you built this one, it qualifies. Your organization also needs skill sharing turned on, because sharing a plugin with individual people follows that setting.